A developer at a small logistics firm has built an agent that reads shipment records, and she is about to paste a database password into its config file. Anthropic's guide "Zero Trust for AI agents" rules that out even at Foundation, its minimum tier of security. For service authentication, meaning how an agent proves its identity to databases, APIs and other services, Foundation calls for short-lived tokens issued by an identity provider, with automatic refresh. The guide's reason is that static API keys and shared service-account passwords are among the first things an attacker with model-assisted code analysis will find. She should implement OAuth 2.0 or similar token-based authentication, issue tokens whose expiration is measured in minutes, automate refresh so that no human intervenes, and never embed credentials in code or configuration files.